Five freelancers are jointly building a board game rules app. Some pay for Claude Pro, others for Max, and nobody has a Team or Enterprise plan. They want one shared view of their Claude Code use, plus notifications on thresholds they define themselves.

OpenTelemetry export from Claude Code suits them because it works on any plan. The other routes are closed. The Claude Code Analytics API does not return usage from subscription sign-ins such as Pro or Max. The Claude Enterprise Analytics API is limited to Claude Enterprise organizations, and the Analytics dashboard in claude.ai requires Team or Enterprise.

The same integration addresses their second wish. It is the option to consider for real-time monitoring, custom metrics, and alerting, whereas the Claude Code Analytics API provides daily aggregated metrics only. Setup is described in "Monitoring usage with OpenTelemetry" at https://code.claude.com/docs/en/monitoring-usage.